Luis, a freelance grant writer, built up months of conversations and remembered context with Claude through a feature that has since been switched off. He assumed all of it would carry over automatically, and now he is not so sure.

It will not carry over by itself. Anthropic's Claude changelog entry of December 11, 2026, which retired Dispatch in Claude Cowork, states that Dispatch memory and chats don't move on their own. Luis has to save them himself, and there are two routes, both available only where his organization allows it. On any plan, he can download his Dispatch memory, chats, and task list. On Pro, Max, and Ultra plans, he can instead copy them to a private project.